**Q: Workflow or agent with Claude? How do I pick?**

Ask yourself whether you already know the steps. Claude Academy's course on Claude with Google Cloud's Vertex AI draws the line there. A workflow is a structured sequence that you define in advance, and it is the better choice when you know exactly what has to happen to complete the task. An agent is the better choice when the path forward isn't clear: you hand Claude a goal and a set of tools, and Claude works out how to combine them. Agents come with significant drawbacks in reliability and cost, so weigh those before choosing one for a task whose steps you could simply write down.